A regional HR director receives a termination memo that a colleague produced with an AI plugin. The memo looks finished, and he asks whether he can treat it as the legal answer and act on it today.

He cannot. The README of the Employment Counsel Plugin (`employment-legal`), part of Anthropic's anthropics/claude-for-legal repository on GitHub, states: "Every output is a draft for attorney review — cited, flagged, and gated — not a legal conclusion."

The README divides the labor clearly. The plugin does the working steps: it reads the documents, applies the company's playbook, finds the issues and drafts the memo. A lawyer then reviews, verifies and decides. The director's next step is therefore to send the memo to employment counsel as a draft and wait for the lawyer's decision before treating anything in it as settled.